A reviewer at a health plan keeps several browser tabs open all day: one for coverage rules, one for diagnosis codes, one for confirming a provider's identifier and one for medical literature. She would rather have an assistant reach those references directly. Anthropic says Claude can connect to the CMS Coverage Database, ICD-10, the NPI Registry and PubMed. These links are called connectors, and Anthropic presents its healthcare connectors as bringing coverage policies, coding systems and clinical guidelines together in one place. A sample prior authorization review on Anthropic's Claude healthcare solutions page shows three of them in its audit trail: the NPI lookup cites the NPI Registry MCP, the ICD-10 validation cites the ICD-10 Database MCP, and the coverage search cites the CMS Coverage Database MCP.